A clinic administrator is writing a short operations guide for a family law clinic, and he needs to tell the faculty when setup should be run and when it can be left alone. For the legal-clinic plugin in Anthropic's claude-for-legal repository, setup is the cold-start-interview skill, the supervising professor's interview that writes the clinic's context file, CLAUDE.md. The skill names four occasions for using it:

- on a fresh install;
- when the clinic's CLAUDE.md still has placeholders;
- when redoing setup, with `--redo`;
- when re-checking integrations, with `--check-integrations`.

His guide lists the command as `/legal-clinic:cold-start-interview`. He notes that it is designed as a one-time setup, so a CLAUDE.md that is already populated counts as configured and the interview is skipped unless `--redo` is given.